# How to branch on `stop_reason` after a Messages API call in Python

Whenever a call to the Claude Messages API succeeds, the response reports why generation ended. The report is in `stop_reason`, a top-level field that sits beside `stop_sequence` and `stop_details`. A reply that finished normally contains these lines:

```json
"stop_reason": "end_turn",
"stop_sequence": null,
"stop_details": null
```

**Step 1: separate errors from stop reasons.** An error means the request could not be processed. A stop reason belongs to a request that worked, and it guides the next move: accept the output, carry the conversation on, try again, or switch to another model.

**Step 2: handle the normal finish.** The value seen most often is `end_turn`, a natural completion.

```python
client = anthropic.Anthropic()

response = client.messages.create(
    model="claude-opus-5-6",
    max_tokens=1024,
    messages=[{"role": "user", "content": "Name three primary colors."}],
)
if response.stop_reason == "end_turn":
    for block in response.content:
        if block.type == "text":
            print(block.text)
```

Applications that use async tools need extra care here, since a tool call may be unfinished when `end_turn` comes back.

**Step 3: handle tool calls.** On `tool_use`, execute the tool that Claude asked for and send back what it produced. If a server tool call has no result block yet, a later response completes it.

**Step 4: add the remaining branches.** The other values are `max_tokens`, `stop_sequence`, `pause_turn`, `refusal`, `model_context_window_exceeded`, `server_timeout` (beta) and `schema_enforcement_failed`.

**Step 5: check whether the request enables Resumable Messages.** This beta feature lets a single turn stretch over several requests. For such a request, `tool_use`, `max_tokens`, `pause_turn`, `refusal` and `model_context_window_exceeded` follow the Resumable Messages procedure, and the standard handling in these steps does not apply to them.